**Sharing an advisor allowlist between Sonnet 5, Haiku 5.5 and Opus 4.6**

*Three services, three main models: `claude-sonnet-5`, `claude-haiku-5-5`, `claude-opus-4-6`. Can I keep a single allowlist for the Claude API advisor tool (beta)?*

Yes, a list of 15 works for all three executors (the request `model`):

- Mythos and Fable, each at 5.2, 5.1 and 5
- `claude-opus-5-6`, `claude-opus-5-5`, `claude-opus-5`, `claude-opus-4-8`, `claude-opus-4-7`
- `claude-sonnet-5-6`, `claude-sonnet-5-5`, `claude-sonnet-5`
- `claude-haiku-5-5`

For `claude-sonnet-5` and `claude-haiku-5-5` that is the whole set. A `claude-opus-4-6` executor has a sixteenth option, `claude-opus-4-6` itself. Leave that ID off the shared list, because the other two executors answer it with `400 invalid_request_error`. The `claude-opus-5-6` entry also needs an organization that meets its data retention requirement.